`max_tokens` shouldn't be set to a large value on a Claude API request that doesn't stream. The concern is the network between you and Anthropic: some networks might drop a connection that has stayed idle for a certain period. If that happens, the request can fail or time out, and no response from Anthropic reaches your code. For requests that run longer, such as those sent from the Anthropic TypeScript SDK with a high `max_tokens`, consider the streaming Messages API.